Before launch, the founder of a podcast show-notes service needs a monthly cost estimate for about 10 million input tokens and 2 million output tokens. Claude Platform quotes base prices per MTok, meaning per million tokens, with separate input and output rates.

| Model | Input / MTok | Output / MTok | Estimate |
| :-- | :-- | :-- | :-- |
| Claude Fable 5.2 | $8 | $40 | $160 |
| Claude Opus 5.6 | $4 | $20 | $80 |
| Claude Sonnet 5.6 | $2 | $10 | $40 |
| Claude Haiku 5.5 | From $0.10 | From $0.50 | From $2 |

The Claude Haiku 5.5 figures are starting prices, so its estimate is a floor. All four rows use base rates. Batch API requests are 50% off, and cache writes, long-context and per-platform pricing are listed on the Pricing page.